Restoring older files after a move from directory storage takes one action on a self-hosted Claude Managed Agents server: set the file store back to the directory that first held them. For example, an operator who switched from a directory to a bucket finds that files uploaded before the switch now fail. Keeping the directory is necessary but doesn't end the failures, because they last until the server is changed back. The symptom that identifies this case in the preview Files API is a `500` error.